**Q: My Zoom questions tend to sprawl across several products at once. How does the Zoom plugin for Claude decide which of its skills should handle something like that, and will it pepper me with questions first?**

The `zoom-general` skill, part of the partner-built Zoom plugin in Anthropic's knowledge-work-plugins repository, serves as the classifier and chaining layer for complex developer queries. It lays out four steps:

1. Detect product signals in the query.
2. Pick one primary skill.
3. Attach secondary skills for auth, events or deployment edges.
4. Ask one short clarifier only when two routes match with similar confidence.

The result is a chain, an ordered list with the primary skill first and supporting skills after it. Under these steps, clarification is limited to a single short question, reserved for the case where two routes are close.